The policy owner's signing key is one of two credentials that Anthropic's openshell-policy quickstart adds to those of the `../openshell` demo. It signs ceilings, the files that state the most network access any session of a given kind of agent may ever hold in an NVIDIA OpenShell sandbox. The quickstart's README says this key belongs on no machine that runs agents.